**My agent freezes whenever it kicks off a test suite. Can Claude do anything else in the meantime?**

*I built a coding agent on the Claude Messages API. When Claude calls my test runner, the user watches a spinner for minutes, even when they only want to ask something quick.*

Use async tools, a stable Messages API feature available on select models. With ordinary tool use, Claude is stuck until the test run hands back its result, so it can neither reply nor move on to another task. Async tools remove that block. Your application responds to the slow call immediately, Claude carries on working, and you deliver the real test output later, once the run has finished.